Kofi runs a small studio with two connectors in the Claude directory's developer portal. One went public yesterday and the other is still in review. Neither shows a reliability verdict, and he worries both servers are broken.

The two labels he sees describe missing data, not failures. On the health badge, which summarizes a directory server's recent reliability, **Not enough data** means request errors haven't been measured yet; the beta metrics update daily, so his new server may simply not have been measured. **Not live** means the server isn't published yet, and health appears only after publication. Kofi can check the published connector again after the daily update. The one in review will show **Not live** until it's published.